A floor plan that Claude must consult across many separate requests does not have to be encoded and attached every time. The developer can upload it a single time, keep the identifier that comes back, and put that identifier in each subsequent message's `image` block. Skipping base64 also removes the encoding overhead. This "upload once, reference many times" approach is provided by the Files API, and the identifier is called `file_id`. Platforms limited to base64 image sources, namely Amazon Bedrock and Claude Models on Google Cloud (Google managed), cannot use it.